**Walking a long file list, or narrowing it to known IDs**

An application with many uploads may need to step through the list in pages or look at just a few known files. The Files API on the Claude API handled both cases as of August 19, 2026, provided the `files-api-2025-04-14` beta header was absent from the request. Pagination used `page` and `next_page`, and narrowing the list used the `ids[]` filter.